**partialJson or partialJSON?**

*Question:* I typed `$event->delta->partialJson` to watch Claude's tool input come in through the Anthropic PHP SDK, and it isn't working. What's the property really called?

*Answer:* It is `partialJSON`, with all four letters of `JSON` in capitals. The property belongs to `InputJSONDelta`, the delta type that carries tool input while it streams, so test the delta's class first:

```php
foreach ($stream as $event) {
    if ($event instanceof RawContentBlockDeltaEvent && $event->delta instanceof InputJSONDelta) {
        echo $event->delta->partialJSON;
    }
}
```

Treat these fragments as display material. To execute the tool, take the parsed input from the final message that `Anthropic\Lib\Streaming\MessageAccumulator` builds, and validate it, because input that isn't valid JSON comes back empty. On `->beta->messages`, use the `Beta`-prefixed classes in `Anthropic\Beta\Messages`.